Two needs came up for a consultant preparing a client demo: written instructions she could read through, and a way to avoid typing every step by hand. For Claude Gateway on Google Cloud, both exist. The walkthrough is published at https://code.claude.com/docs/en/claude-apps-gateway-on-gcp. The script is `setup.sh`, found in `examples/gateway/gcp` of the anthropics/claude-code repository, and it scripts that walkthrough end to end via `gcloud`.

Because the script follows the walkthrough from start to finish, she could read the page to understand the steps and then let `setup.sh` carry them out. The deployment it belongs to runs Claude Gateway on GCP with Agent Platform (formerly Vertex AI) as the upstream. Like the other files in that directory, `setup.sh` is a working example rather than a supported production deployment, so she expected to adapt it to the client's environment.